Late indexing affects window polling of the Activity Feed in Anthropic's Compliance API even when windows tile cleanly: an activity that indexes after its window has closed never appears in a later window. The remedy has two parts. Deduplicate on the activity `id`, and then either widen each new window to overlap the previous one by a few minutes or run a periodic reconciliation pass that re-queries an older window.